**Q: `/ship` says "By its name, this file may hold secrets" about my `password.txt`. There's nothing sensitive in it, just placeholder text. Can I get past this?**

Yes. Before committing, Claude Code's `/ship` looks at the name of each changed file, and names such as `.env` or `password.txt` trigger that message, or the plural `By their names, these files may hold secrets`. Since your file holds no secret, commit your work yourself on a branch other than the default branch.

When a flagged file does contain a secret, set it aside instead, for example in your shell:

```bash
git stash push -u -- <file>
```

In both cases, finish by running `/ship` again with the same arguments.